A dedicated account for Claude, such as `claude@yourcompany.example.com`, is the account an admin should always use when connecting a service to Claude Tag. A personal login should not be used for this. The reason is how connectors (Claude's links to outside services) are shared: any person in a channel where the connector applies can use it through Claude. Everything the connected account can reach therefore becomes available to all members of those channels.